**Q: My `/claude-api hillclimb` setup only has `build-report-lite.mjs`. I assumed "lite" meant the same report with less styling, so where are the trend charts?**

Lite is a smaller report, and charts aren't part of it. `build-report-lite.mjs` writes a summary table plus per-case rows, where each eval case shows the primary metric for every round. It also links to each trace file, the recorded conversation for a case, so you can open transcripts directly. Trend charts, side-by-side transcript comparison and per-round diffs come from the full viewer, `build-report.mjs`. Since the lite report shows only the primary metric, look at the markdown status table in `narrative.md` for the guardrail, performance, `$/run` and `spend` columns.